**I'm about to send an LBO to IC. Am I right that the audit-xls skill's "model" option is the one to pick?**

Yes. In the audit-xls skill from Anthropic's anthropics/financial-services repository (earnings-reviewer plugin), the model scope is the deepest of three audit levels, the other two being selection and sheet. It is intended for DCF, LBO, 3-statement, merger, comps or any integrated financial model before that model goes to a client or IC. The model-integrity checks run only at this scope, so a selection or sheet audit would skip them. Before running those checks, Claude is told to identify the model type, which can be DCF, LBO, 3-statement, merger, comps or custom, and then to apply the checks appropriate to it.